**One shared allowance of 60 write requests per minute**

Sixty requests per minute is the ceiling for each Claude Enterprise organization across every Plugins API request that creates, changes, or deletes something. If an organization has already sent 45 create or change requests within a minute, 15 remain for deletions in that minute. A cleanup job should plan around this shared count, because each call to `DELETE /v1/organizations/plugins/{plugin_id}`, the Delete Plugin endpoint, draws on it.